"The Founder's Playbook: Building an AI-Native Startup" is an Anthropic guide for startup founders. Its chapter on the Idea stage, the phase where an idea meets reality, argues that startup success in 2026 requires the discipline of not building until the evidence justifies it. The guide assigns four kinds of work to this stage: research, customer discovery, competitive analysis and honest evaluation of disconfirming evidence. All four come before the founder asks Claude Code, Anthropic's agentic coding environment, to generate the first line of production code.